# Design note: keeping tenants apart under Enterprise Managed Auth

A multi-tenant product that supports Enterprise Managed Auth for its Claude connector (Team and Enterprise plans) receives identity assertions, signed JWTs exchanged for access tokens, from many customers at one token endpoint. Each customer's tenant is called a workspace, and each workspace trusts its own issuers. The design separates choosing a workspace from trusting an assertion.

**Choosing.** An assertion resolves to a single workspace before validation begins. Where the product uses tenant IDs and `aud_tenant` is present, the claim decides. In all other cases the server picks the workspace that registered `iss`, and it turns the assertion away if none did or if two or more did. `aud_tenant` exists for the situation in which `iss` alone is ambiguous.

**Why `aud_tenant` proves nothing.** The value is the product's own workspace ID, entered by an administrator: in Claude for Claude-issued assertions, or in the identity provider, if it has such a field, for the others. Claude performs no check on it. It selects a workspace and must not be used for anything more.

**Trusting.** The Issuer check asks whether `iss` is, character for character, one of the chosen workspace's trusted issuers. Claude's issuer URLs take the form `https://identity.anthropic.com/issuers/<issuer-id>` and differ only in the path. Comparing the host or a prefix would therefore accept users who belong to other customers. No keys are fetched until this check succeeds.

**Binding to this server and client.** Later checks tie the assertion to the request at hand. `aud` must equal the authorization server's `issuer` just as it is published, either as a string or as an array containing that one element. The `client_id` claim must be the same as the token request's `client_id`, and the assertion must contain `sub`.